**Could someone give me a concrete sample of what goes under the frontmatter in an Agent Skill? I learn best by copying a pattern.**

The body of `SKILL.md` holds procedural knowledge: workflows, best practices and guidance on how to do the job. A PDF-processing Skill might open with a "Quick start" heading that tells Claude how to pull text out of a document in Python:

````markdown
# PDF Processing

## Quick start

Use pdfplumber to extract text from PDFs:

```python
import pdfplumber

with pdfplumber.open("document.pdf") as pdf:
    text = pdf.pages[0].extract_text()
```
````

The pattern is a heading, a short directive and a working snippet. Claude reads this content when a request matches the Skill's description, then follows it to complete the task.